**Interrupting a query during a pending hook callback (Claude Agent SDK)**

An interrupt sent to a Claude Agent SDK query while a hook callback is still pending causes Claude Code to cancel the pending tool call. A hook callback is application code that the SDK runs on an agent event, for example `PreToolUse`, which fires before a tool call. Before Claude Code v2.1.208, interrupting during a pending `PreToolUse` callback did not guarantee this result, and the tool call could still proceed.